Some requests in a grant-proposal drafting tool ask Claude for a short cover paragraph, while others ask for a full narrative with room for tens of thousands of tokens. The developer, who uses the Claude API Rust SDK, wants a rule for choosing between `create()` and `create_stream()`.

The number to check is the request's `max_tokens`, the cap on output tokens. When it is above 21,333, stream the request. With the SDK's default timeout, `create()` fails on such a request before sending it, so Claude never sees the prompt. The full narratives therefore go through the streaming call:

```rust
let params = params.max_tokens(64000);
let mut stream = client.messages().create_stream(params).accumulate().await?;
```

A cover paragraph with a `max_tokens` of 2,000 sits below the 21,333 line, so this failure doesn't apply to it.